Kenji, a mobile developer, added a team label to his project's Claude Code settings file so his usage would be grouped with his squad's. He works in a local Code tab session in Claude Desktop, and the label never shows up in the telemetry backend. Moving it to his user settings changed nothing.

This is expected behavior. Desktop sets both `OTEL_RESOURCE_ATTRIBUTES` and `OTEL_SERVICE_NAME` itself in local Code tab sessions. If no managed source sets either variable, Claude Code ignores them in user, project and local settings files.

The working route goes through his administrator, who puts the variables in the `env` block of a Claude Code MDM policy or managed settings file. Local sessions use them from there when the policy or file doesn't set `policyHelper` and developers run Claude Desktop v4.20458.0 or later with a Claude account.